**Glossary: terms used in Claude Platform data residency**

**Data residency.** Controls for where data is processed and stored. Only select Claude models support the feature.

**Inference geo.** The geography in which model inference runs, expressed as `inference_geo`. The two values are `"global"`, the default, and `"us"`, which limits inference to US-based infrastructure.

**Per-request setting.** One of two ways the Messages API applies an inference geo: the caller includes `inference_geo` in an individual `POST /v1/messages` call.

**Workspace default.** The other Messages API route. An inference geo is set as the default for the workspace, through the `default_inference_geo` setting in the Claude Console. Claude Models on Google Cloud (Anthropic managed) does not allow the workspace's inference geo settings to be configured.

**Pin.** In Claude Managed Agents, an `inference_geo` value placed in an agent's model configuration. It fixes the geography that serves model requests for sessions running that agent.

**Session override.** A different `inference_geo` for one Managed Agents session, supplied at session creation, that replaces the agent's pin for that session.

**Unpinned agent.** A Managed Agents agent whose model configuration carries no `inference_geo`. It takes the workspace's default inference geo on each request.

**Zero data retention eligibility.** Data residency is eligible, with restrictions that apply to Covered Models.

**HIPAA eligibility.** Data residency is eligible for HIPAA readiness.

**Applicable endpoint.** The endpoint to which those two eligibility statuses apply: `/v1/messages` called with `inference_geo`.

**Usage and Cost Analytics API.** The API for tracking usage and costs by inference geo.